**We haven't picked a cloud yet. Where can we get async tools for Claude?**

Async tools on the Messages API let your application report a slow tool call as running and deliver its result later. You can use them on:

- the Claude API
- Claude Models on Google Cloud, both Anthropic managed and Google managed
- Microsoft Foundry, hosted on Anthropic or hosted on Azure
- Amazon Bedrock
- Amazon Bedrock (bedrock-runtime), through InvokeModel only, not Converse, and not in AWS GovCloud
- Claude Platform on AWS

Pick the model and the platform together. Only select models support the feature, and each platform's list can differ. Claude Mythos 5, for instance, is supported on the Claude API and Amazon Bedrock but not on bedrock-runtime or Claude Platform on AWS.